**I just spent an afternoon coaching an agent through our release checklist until it finally got things right. Can I turn that into something reusable, or do I start a skill from a blank page?**

That conversation is good raw material, and working from it is a recommended way to create an Agent Skill, a reusable set of instructions in a `SKILL.md` file. The method is to complete a real task in conversation with an agent, supplying context, corrections and preferences while the work happens, and then extract the reusable pattern into a skill. You have already finished the first half. What remains is to go back over the session, pull out the parts that would apply again next time, and write them up as the skill's instructions.